**Q: I have a list of Claude Enterprise user IDs and was going to make one call per person to get their caps. Is there a better way?**

Batch them. The effective-limits list in the Spend Limits API accepts several IDs through `user_ids` and returns the limit that applies to each member:

```python
client = anthropic.Anthropic()

effective_limits = client.beta.organization.spend_limits.effective.list(
    user_ids=["user_01AbCdEfGh", "user_01JkLmNoPq"], limit=100
)

for effective_limit in effective_limits:
    scope = effective_limit.scope
    if scope.type == "user":
        amount = effective_limit.amount or "unlimited"
        print(f"{scope.user_id}: {effective_limit.period_to_date_spend} of {amount}")
```

In this Python loop, rows whose `scope.type` is `"user"` give you the member in `scope.user_id`, the cap in `amount`, and spend so far in `period_to_date_spend`. You need an Enterprise Admin API key with `read:spend_limits`.